Three different Claude model names turn up in the code that a developer inherits at a property-listing startup, where each service drafts a different part of an apartment ad. She knows that one of them, Claude Sonnet 5, is a legacy model, but she has been guessing about the other two from old commit dates.

Claude Platform has one place that answers this: the Model deprecations page at https://platform.claude.com/docs/en/about-claude/model-deprecations. It gives the lifecycle status of every Claude model, so she can look up all three names there rather than Claude Sonnet 5 alone. Lifecycle status says where a model stands. For Claude Sonnet 5 (`claude-sonnet-5` on the Claude API) it is Active (legacy): the model is still available, Claude Sonnet 5.6 is the current Sonnet model, and Anthropic suggests considering a migration to it.